**Q: My system prompt holds long procedures for refunds, escalations and account merges, and any given chat needs maybe one. I know tool search defers tools. Anything like that for instructions?**

Skills fill that role on the Claude API. Just as tool search keeps deferred tool definitions out of context until Claude loads them, skills keep instructions out of context until they're needed. Your procedures would no longer all be read on every call. The catch is that Claude may spend turns fetching text it previously read inline, and the change can add a call or tokens elsewhere. Whether the deferral is worth keeping is a question for your eval. Moving instructions out of `system` is an edit to make between conversations.